# How to verify an MCP tunnel release with cosign

Before upgrading a Claude Enterprise MCP tunnel, confirm that its Helm chart and its two images, `tunnel-gateway` and `tunnel-client`, carry valid signatures and provenance. This requires cosign 3 or later.

**1. Collect the values.** Copy the chart version and three digests (chart, gateway and client) from the MCP tunnel releases page. Each digest begins with `sha256:`. The registry is the wrong place to read them, because an older signed release would pass the same signature check. Should the signing identity change, the releases page lists the new value for `--certificate-identity-regexp`.

**2. Fill in the placeholders and run the check.**

```bash
(
  set -- \
    --certificate-identity-regexp '^https://github\.com/anthropics/(mcp-gateway|tunnel)/\.github/workflows/publish\.yml@refs/heads/main$' \
    --certificate-oidc-issuer https://token.actions.githubusercontent.com
  for REF in \
    us-docker.pkg.dev/anthropic-public-registry/charts/tunnel@<chart-digest> \
    us-docker.pkg.dev/anthropic-public-registry/images/tunnel-gateway@<gateway-digest> \
    us-docker.pkg.dev/anthropic-public-registry/images/tunnel-client@<client-digest>
  do
    cosign verify "$@" "$REF" > /dev/null &&
      cosign verify-attestation --type slsaprovenance1 "$@" "$REF" > /dev/null &&
      echo "Verified $REF" || exit 1
  done
)
```

For each reference, `cosign verify` checks the signature and `cosign verify-attestation` checks the provenance. A `Verified` line prints only when both succeed, and the loop exits at the first failure.

**3. Count the `Verified` lines.** Three lines mean the release can be deployed, and it is deployed by those same digests. A team that uses a private registry copies the release there. Fewer than three lines mean the release must not be deployed. Leave every file of the install unchanged until all three artifacts pass.